**Q: There's an internal admin service on a port we'd need to allow for grants. It accepts anything from our network. Can I fence it off with `urls`?**

You can't. In self-hosted Claude Managed Agents, the `urls` setting of a workload authorization grants (beta) entry places no limit on outgoing MCP requests. Anyone able to save an agent or start a session can make your server send MCP requests to any path on allowed hosts and ports. Never allow a port where a service trusts requests from your network. Before you allow any hosts, the authorization server's owner and the MCP server's owner must both confirm that no port needed for grants has such a service. If either can't, stop, and look in the documentation in your release's archive for other ways to protect that service.